**Worked example: assigning nine Agent Skills to three teams**

A company has written nine Agent Skills, each a folder with a `SKILL.md` file that instructs Claude in one workflow. All nine were uploaded through the Skills API, and the first plan was to give every user the full list. The platform admin sorts them by organizational role instead.

| Role | Skills in the bundle |
| --- | --- |
| Finance | Audit preparation, data validation, report generation |
| Sales | Proposal generation, CRM operations, pipeline reporting |
| Engineering | Incident response, code review, deployment workflows |

One test decides each placement: is this Skill relevant to the role's daily workflows? Pipeline reporting is daily work for a salesperson and not for an engineer, so it appears only in the sales bundle. The purpose of the grouping is to keep each user's active Skill set focused.

Two requests follow. First, a finance analyst asks to use the data validation Skill on claude.ai and cannot find it. That is expected, since custom Skills uploaded to the API are not available on claude.ai or in Claude Code, and each surface takes a separate upload. The admin uploads it from the Git repository, which the company keeps as its single source of truth, and adds claude.ai to a synchronization process that the company runs itself.

Second, the sales team edits one line of the proposal generation Skill and asks to skip approval. The admin declines. Each update is handled as a new deployment with a full security review, and the full evaluation suite runs before the new version is promoted to production.